Two founders of a music lesson startup are sketching a mobile app with live video. One of them is filling in a planning spreadsheet and needs a size figure for the video component on each platform.

For the Zoom Video SDK, one of Zoom's software development kits for mobile apps, she can enter the same number twice. The SDK Size Optimization guide in the Zoom plugin, part of Anthropic's `knowledge-work-plugins` GitHub repository, lists the Video SDK at about 75 MB on iOS and Android. The figure is approximate, and the guide gives it as a single row with no breakdown by CPU architecture.

The guide treats the Zoom Meeting SDK differently: it lists about 107 MB for a universal iOS build and several Android figures that vary by architecture. She should take care not to copy those numbers into the Video SDK column.